**Someone picked up a chat today that they started before we upgraded their claude.ai project. Which project and tags does that usage land on?**

The classic project and its tags. What decides it is when the chat or session started: usage from chats and sessions that began before the upgrade still counts under the classic project, even though the upgrade archived it. New work runs in the upgraded project, a separate project in the new projects experience with its own ID. Expect usage on both, and keep the classic project's tags accurate for the older chats. The project tag endpoints, in beta under the header `ce-project-tags-2026-10-09`, accept either ID, so you can manage the tags on each project.